Pricing for Claude Haiku 4.5 is quoted per MTok, meaning per million tokens. Input costs $1 / MTok and output costs $5 / MTok. Prompt caching adds three further rates: $1.25 / MTok for a 5-minute cache write, $2 / MTok for a 1-hour cache write, and $0.10 / MTok for a cache read. Requests sent through the Batch API receive a 50% discount on both input and output. These rates are specific to Claude Haiku 4.5, and cache read prices differ on other Claude models.